**Can you deploy right after the fingerprints match?**

Not immediately. A certificate authority (CA) that an Owner just added to a Claude Enterprise MCP tunnel may need some time before it applies, and requests fail unless the issuing CA is active on the tunnel. Give it 1 minute, then deploy. That short delay is the final step of the procedure for adding a CA to the tunnel.